A wedding photography service wants help choosing album shots from 400 pictures. The developer embeds them all as base64 and the request fails, although 400 is below the 600 images per request that the Claude API allows for models other than those with a 200k-token context window.

The request size limit can be reached before the image count. It is 128 MB on the first-party Claude API, and other platforms set their own. The Files API keeps the payload small: upload each picture once and reference the returned `file_id`. In the Python SDK:

```python
client = anthropic.Anthropic()
with open("photo.jpg", "rb") as f:
    file_upload = client.files.upload(file=("photo.jpg", f, "image/jpeg"))

image_block = {
    "type": "image",
    "source": {"type": "file", "file_id": file_upload.id},
}
```

Many large images can still fail before 600 with the Files API, so downsample or shrink files before uploading. Amazon Bedrock and Claude Models on Google Cloud (Google managed) accept only base64 sources.